**Under unified HIPAA, is everything inside Claude chat covered? Voice, projects, artifacts, files?**

Much of it, with exceptions. On a Claude Enterprise plan with the unified HIPAA configuration applied, your Business Associate Agreement (BAA) treats them this way:

- Chat, including voice, web search, and Research, is covered when HIPAA is enabled. It needs a BAA accepted after December 2, 2025.
- Classic projects are covered when used in chat.
- Artifacts are covered only if they're legacy artifacts created in a chat. New artifacts aren't.
- File creation and code execution are covered when an Owner has them on, but network access and external websites are excluded.

Keep protected health information out of the uncovered parts.